The break-trace skill in Anthropic's GL Reconciler plugin (`anthropics/financial-services`) lists four allowed values for each of two fields in the JSON it returns for a traced reconciliation break between the general ledger and a subledger. The `owner` field is one of ops, reference-data, accounting or upstream-system. The `action` field is one of monitor, adjust, raise-ticket or suppress.

```json
"owner": "ops | reference-data | accounting | upstream-system",
"action": "monitor | adjust | raise-ticket | suppress"
```